**Doesn't the Claude Code login wizard set up everything for Vertex AI, including my GCP project?**

It covers only the Claude Code side. The work on the GCP side is yours, and you do it once per project.

Two things are needed there for Google Cloud's Agent Platform, formerly Vertex AI. First, enable Google Cloud's Agent Platform API for the project. Second, request access to the Claude models you want in the Agent Platform Model Garden at https://console.cloud.google.com/vertex-ai/model-garden. Your account also needs the appropriate IAM permissions.

Once those prerequisites are done, run `claude` and go through the wizard. It verifies which Claude models your project can invoke and lets you pin them.